An events-ticketing company is retiring the Amazon S3 bucket that its support assistant's workspace used to use. A teammate says the Claude Console shows **Deleting**, but the developer's script still prints `draining`, and he is searching for a separate deleting value.

The signal is a flag on the draining status. With customer-owned storage for Enterprise Frontier Safeguards (EFS, in beta), the Admin API gives `status.type` as `draining` when no workspace uses a bucket now but at least one did before. For that type, `status` also contains `removal_started`. The field is `true` once a delete has begun, and that is when the Console shows **Deleting**.

His script should read both values: if `status.type` is `draining` and `removal_started` is `true`, it reports **Deleting**. A storage destination in that state can't be used while Anthropic finishes the delete.